**Worker hosts: the operator's four duties**

Worker hosts are the machines that run your worker in a Claude Managed Agents (beta) self-hosted sandbox. The worker is the program that carries out the agent's bash and file tool calls and returns each result. Once you choose a self-hosted sandbox, you operate these hosts, and four jobs come with them:

- Harden the sandbox image.
- Control network egress.
- Store and rotate the environment key that the worker authenticates with.
- Isolate sessions from each other.

On Claude Platform on AWS and Claude Models on Google Cloud (Anthropic managed), the worker uses the platform's credentials and has no environment key.